**Asked by a build engineer:** My plan for our CI pipeline is `ant auth login --no-browser`, since the runners are headless. That's what the flag is for, right?

**Answer:** Not for CI. `--no-browser` is still an interactive sign-in: the `ant` CLI prints an authorize URL, and then the returned code has to be pasted back into the terminal. It suits a remote host or any environment without a local browser. Interactive sign-in as a whole is intended for local development and scripting on your own machine.

For CI, servers and containers that call the Claude API non-interactively, use Workload Identity Federation. `ant auth status` prints which credential source the CLI selected, federation included, but it is not a health check, so don't script against its exit status.